**Q: Deleting my own Zoom recording takes a write scope rather than a read scope, right? And what about phone access?**

Yes. According to the authorization-patterns reference in the Zoom plugin (a partner-built plugin in the anthropics/knowledge-work-plugins repository), listing your own recordings needs `recording:read`, while deleting one of them needs `recording:write`. Phone operations split the same way: accessing your own phone needs `phone:read`, and managing phone settings needs `phone:write`.

Those four are user-level OAuth scopes, meaning permissions carried by a user's access token. Each has an admin counterpart for Server-to-Server apps: `recording:read:admin` for listing, `recording:write:admin` for deleting, `phone:read:admin` for phone access and `phone:write:admin` for managing phone settings.